Calls to a university library's MCP server begin failing partway through the afternoon. Oluwaseun, the developer on duty, suspects the token has expired or was issued for a different service, and he is about to copy it into a separate decoding script.

The **Auth** tab (`a`) of the MCP Inspector TUI does the decoding for him. Along with the authorization status, client ID, and the other fields shared with the web client's Connection Info panel, it shows the access token's claims, which are the statements encoded inside the token. The claims listed are issuer, audience, subject, scopes, and issued-at and expiry times relative to now. Expiry and audience address his two suspicions directly.

These claims are decoded but unverified. They report what the token says about itself and do not prove that it is valid.